An unsuccessful license check does not stop the Windows Custom UI app in the partner-built Zoom plugin, found in Anthropic's knowledge-work-plugins repository. After creating the Custom UI manager of the Zoom Meeting SDK, the app compares the check's result with `SDKERR_SUCCESS`, logs a warning when they differ, and keeps going. The example labels the step optional, and the call involved is `pCustomUIMgr->HasLicense()`:

```cpp
err = pCustomUIMgr->HasLicense();
if (err != SDKERR_SUCCESS) {
    std::cout << "WARNING: HasLicense returned " << err << std::endl;
}
```